**Getting events into and out of a session in the Claude API beta**

When an application needs to deliver events to a session in the Claude API beta, it calls `POST /v1/sessions/{session_id}/events`. Reading them back can be done in two ways: as a list, with `GET /v1/sessions/{session_id}/events`, or as a stream, with `GET /v1/sessions/{session_id}/events/stream`. The session's ID replaces `{session_id}` in all three paths. Anthropic's beta reference titles these operations Send Events, List Events and Stream Events, in that order.